No promise of uptime, support, or continuity comes with the Claude Platform feature for reaching private Model Context Protocol (MCP) servers. Cloudflare, whose network carries the traffic, does not commit to the availability of that transport, and Anthropic can change or end the feature whenever it chooses. These "as-is" terms apply to MCP tunnels, whose status on the Claude API is research preview. Developers who want to try them ask for access through the form at https://claude.com/form/mcp-tunnels.